`prefix_binding_mismatch` is the reason that points at your own harness, meaning the code that builds each Claude Messages API request. It appears in `input_transformations` (beta header `thinking-binding-controls-2026-08-01`) when history you had already sent was changed before a thinking block was replayed, for example through truncation or a re-rendered system prompt. Its neighbor `model_binding_mismatch` has a different cause: the conversation moved to a model that cannot read the block. That second reason is not a bug in your code.